**Teleported cloud session opened with an empty conversation in Claude Code**

*Question:* A while back I teleported a cloud session into my terminal. Claude Code said it worked, but the conversation was blank. I've assumed ever since that this is how a failed teleport looks. Still true?

*Answer:* That behavior belongs to older versions. Before v2.1.296, Claude Code didn't retry a failed read of the cloud session's history, and after such a failure it could open the session with an empty conversation and report success. On v2.1.296 and later, when Claude Code finds the session but can't read its history from Anthropic's servers, it leaves the session unopened and prints:

```text
Failed to fetch session from Sessions API: Failed to fetch session logs
```

If you see that message, run the same teleport again.